**The `Anthropic\Messages` namespace and async tools in PHP**

`Anthropic\Messages` contains the classes that the Claude PHP SDK uses for async tools, the Messages API feature for sending a slow tool's result later. `Anthropic\Messages\WaitTool20261101` declares the wait tool through its `with` method. `Anthropic\Messages\ToolResultBlockParam\Status` provides `Status::RUNNING`, passed as `status: Status::RUNNING` inside `ToolResultBlockParam::with(...)` to mark a call as unfinished. Retries are set among the client's `requestOptions`.

```php
new Client(requestOptions: ['maxRetries' => 10]);
WaitTool20261101::with(maxWaitSeconds: 600);
```